**Q: Claude Desktop SSH session says "Ask your admin to set up Claude on" our host. How do I know which versions to install? Does it have to be an exact match?**

Ask the user to select **View details** on the card, then **Copy details**, and send you the text. It lists the versions that the host is missing. For Claude Code the text may give a range instead of a single version, and any version inside that range works.

Sometimes the copied text names no versions. In that case, ask for `ssh.log` from the logs directory on the user's device, since the log names every missing file. This card, `Ask your admin to set up Claude on <host>`, shows up on devices with `sshHostProgramsPreinstalled` on.